**Worked example: probing a Zoom webhook endpoint before deep debugging**

A developer's Zoom webhook receiver is misbehaving, and she starts with the "Webhooks 5-Minute Preflight Runbook", the file `skills/webhooks/RUNBOOK.md` in the partner-built Zoom plugin of Anthropic's knowledge-work-plugins repository. The file exists to catch common failures quickly. It is a recommended operational convention, not a required skill file, since `SKILL.md` is the standard agent-skill entrypoint.

She begins with the reachability check, substituting her own webhook route for the placeholder:

```bash
curl -sS -i "https://your-domain.example/webhook"
```

Next she opens the service logs so that she can watch them while test events are sent. Her service runs under pm2; on docker or systemd she would use that runtime's command instead.

```bash
pm2 logs your-service --lines 100
```

Her service has a health route, so she runs the basic health check too:

```bash
curl -sS -i "https://your-domain.example/health"
```

With the logs open, she works through the runbook's three quick probes: she uses a local test payload to verify the signature path, confirms that a Zoom test event reaches the endpoint and is logged, and scans the logs for repeated non-200 responses, of which there should be none.

A passing result has three parts: the endpoint is reachable over HTTPS, events appear once and responses are consistently 2xx. Suppose that her test event appears twice. She would then compare her handler with the runbook's processing pattern, which is to respond with HTTP 200 quickly, run business logic asynchronously and make the handler idempotent, or safe to re-run, for retries.